Explicit standards for judging creative work can come from a creator's own account of their practice: what they do, how they do it, and how they work. Putting that into words and evaluating against it draws on Description and Discernment. In Claude Academy's "AI Fluency for creative work", this pair of competencies is known as the inner loop.